**Where's the admin switch in Claude Enterprise to stop Cowork scheduled tasks that people have forgotten about?**

There's no dedicated admin control for this today. An agentic task that someone starts and leaves running keeps drawing from your organization's consumption pool even after its owner stops managing it. Cowork scheduled tasks are a clear example: they keep consuming on their cadence whether anyone is watching or not. The fix in Claude Enterprise is a habit for members to adopt. Ask them to scope each task, point it at the files that matter, review their scheduled tasks regularly, and delete any they no longer need, much as they would stop compiling a recurring report nobody reads.